Yaw Khumalo, a platform engineer, has scripted the setup of Claude's Slack access for each new project team. He now wants the same script to swap a team's connected tools and to remove the setup entirely when a project ends.

The unit he is scripting is a Claude Tag Bundle, a named set of access (connectors, Plugins, repositories, credentials, domains) that Claude uses in a Slack channel or workspace. Creating and editing a Bundle work in two places: claude.ai and the beta Claude Tag API. Two actions do not. Changing a Bundle's connectors and deleting a Bundle are possible only in claude.ai. Yaw's script can keep handling creation and edits through the API, but the connector swap and the end-of-project cleanup have to be done by someone in claude.ai.